# Worked example: matching five questions to Claude Help Center articles

A support assistant receives five questions about Anthropic and must point each person to the right reading. All five answers are in "Privacy and legal", a 23-article collection in the Claude Help Center (support.claude.com) whose topics range from privacy practices and certifications to agreements, policy updates and reporting.

**Question 1: "Where does Anthropic describe BAAs?"** BAA stands for Business Associate Agreement. The assistant recommends "Business Associate Agreements (BAA) for Commercial Customers" and notes that the article is about commercial customers.

**Question 2: "What should I read about Covered Models?"** Two separate articles use this term. One is called simply "Covered Models". The other is "Covered Models under a Business Associate Agreement (BAA)". The assistant names both, and suggests the second if the person is asking in connection with a BAA.

**Question 3: "Is there anything on privilege when working with Claude?"** Privilege is one of three subjects, along with confidentiality and how to think about configuration, in the article on using Claude for legal work.

**Question 4: "May I train an AI model on my Outputs?"** The assistant sends the person to "Can I use my Outputs to train an AI model?".

**Question 5: "How do I block Anthropic's crawler, and what happens when a government asks for user information?"** These are two topics with two articles. One covers web crawling and how site owners can block the crawler, and the other covers Anthropic's policy for handling governmental requests for user information.